# Who decides what on a Claude API user profile

A user profile in the Claude API registers an end customer that a platform serves, so that each request can name who it is for. Some of its values are the platform's own statements and others are Anthropic's decisions.

| Type | Whose statement | Values |
|---|---|---|
| `UserProfileExternalUserEntityType` | The platform's | `individual`, `business`, `non_profit`, `government` |
| `UserProfileExternalUserAccountStatus` | The platform's | `active`, `suspended`, `blocked` |
| `UserProfileEnforcementStatus` | Anthropic's | `unrestricted`, `pending`, `restricted`, `banned` |
| `UserProfileProgramStatus` | Anthropic's | `active`, `pending`, `rejected` |

**Stated by the platform.** The `UserProfileExternalUserDetails` object carries details about the entity as the platform gives them, and Anthropic does not verify them. All of its fields are always present, each holding `null` until the platform supplies a value. The entity type says what kind of entity the profile stands for. The account status describes the entity's account on the platform: `suspended` means that the platform has restricted the account and may restore it, while `blocked` means that the platform has barred it.

**Decided by Anthropic.** The enforcement status may gain values beyond the four listed, and a caller should treat one that it does not recognize as `restricted`. The program status is the profile's status in a program, which is a set of capabilities or exemptions that Anthropic approves. What the three values mean is defined by each program's own `status` field.

**How the two sides relate.** The account status records the platform's decision and nothing more. When a platform changes an account from `active` to `suspended`, the statuses that Anthropic itself reports, such as the profile's status in a program, stay as they were. The word `active` appears on both sides of the table, so it matters which field it was read from.